A tool confirmation event is the message a client sends to a Claude Managed Agents session to answer a tool call that has paused for its decision. Such a pause arises in two cases: the call falls under `always_ask`, or it falls under `auto` and no determination was reached. The confirmation names the paused call and allows or denies it. In the Anthropic Java SDK's beta API, `BetaManagedAgentsUserToolConfirmationEventParams` builds this event.